**Is there a sample browser driver I can read?**

*I learn best from working code. Has Anthropic published an example driver for the SDK browser toolset, and can I ship it?*

There is one to read, but it isn't production code. The claude-quickstarts repository has an example browser driver in its `browser-toolset` directory:

https://github.com/anthropics/claude-quickstarts/tree/main/browser-toolset

It comes in both Python and TypeScript, the two SDK languages in which the beta browser toolset is available. A driver is the component that operates the browser on Claude's behalf, and this one controls Chromium through the Chrome DevTools Protocol (CDP). Treat it as study material if you plan to write your own driver. For building an agent, the recommended starting point is a driver published by a provider.